The Claude API has three service tiers, which let an application balance availability, performance and predictable costs. Priority Tier is open only to organizations that already hold a capacity commitment. Standard is the default tier, and it serves everyday use cases at both the pilot stage and the scaling stage. Batch is best for asynchronous workflows that can wait for results or that benefit from running outside an organization's normal capacity. Service tiers are a legacy feature.